`otel-genai-instrumentation` is a skill included in the Honeycomb plugin in the Claude plugin marketplace. It covers instrumenting GenAI/LLM applications with OpenTelemetry for Honeycomb, and its scope includes content capture and agent failure detection. Two of its trigger phrases are "instrument my GenAI app" and "add tracing to LLM calls".